**The dashboard shows success, the user got no answer**

A biology homework helper logs every failed Claude API call, and its error chart is flat. Yet a few students report that a question went unanswered. The developer searches the exception logs and finds nothing for those moments.

Classifier refusals are one explanation to check. Some Claude models have safety classifiers that can decline a request. When that happens, the decline is delivered as a normal response, not as an error. Code that only catches exceptions or counts failed calls will therefore treat a declined request as a success. The fix belongs in the success path: the app has to examine responses that came back normally and handle the declined ones there, for example by showing the student a clear message. This applies to the models that have such classifiers, not to every Claude model.